# Cross-source keys in Claude Code managed settings

Managed settings are the configuration that an organization deploys to developers' machines. Claude Code can receive them from four ranked sources: remote settings, MDM or OS-level policies, managed settings files, and the Windows HKCU registry. The first three are called admin sources. HKCU is not an admin source, because users can write to it.

With `managedSourcesBehavior` at its default, `"first-wins"`, Claude Code selects one source by rank and reads most keys only from it. A defined group of keys is treated differently: a lower-ranked MDM policy or managed settings file can still set them.

Many of these keys concern the sandbox. The binary paths `sandbox.bwrapPath` and `sandbox.socatPath`, the `sandbox.ripgrep` binary, `sandbox.filesystem.disabled` and `sandbox.network.strictAllowlist` are read from every admin source, as are `allowAllClaudeAiMcps` and `forceRemoteSettingsRefresh`. A commit-trailer opt-out in `attribution`, or in the deprecated `includeCoAuthoredBy`, counts from any tier.

Two sandbox keys act as locks, and a single `true` in any admin source engages them. While `sandbox.network.allowManagedDomainsOnly` is on, Claude Code takes the union of `sandbox.network.allowedDomains` and `WebFetch(domain:...)` allow rules over all admin sources. While `sandbox.filesystem.allowManagedReadPathsOnly` is on, it does the same for `sandbox.filesystem.allowRead`.

The `env` block combines one variable at a time. Each variable takes its value from the highest-priority admin source that defines it, so a lower source supplies whatever the higher ones leave unset. A few variables follow rules of their own. The per-variable merge needs Claude Code v2.1.223 or later.